**Briefing for estimators: what to expect from quote-build**

The Claude for Manufacturing plugin includes a quote-build skill that assembles make-to-order quotes with the cost basis shown. Four of its working habits affect how an estimator prepares for a quote and reviews one.

**Rates are collected at onboarding.** Labor, burden and margin rates are commercially sensitive, but the `onboarding` skill captures the values themselves. A note of who holds a rate is not what it records. From then on quote-build resolves each rate from what is on file, so the estimator is not asked for them on every run.

**Setup is recalculated for every quantity.** Setup is the one-time cost of preparing a machine for a job, spread across the pieces made. Claude is instructed to recompute that amortization at each quantity the customer requested. The skill describes this as the arithmetic error most often found in hand-built quotes, and as the one most easily gotten right mechanically.

**Unit prices carry their setup share.** At each quantity break the per-unit price appears with the setup contribution in view. A customer comparing 100 pieces with 1,000 can see why the larger order costs less per piece, and the estimator can defend the gap between the two.

**Past jobs come with their differences.** A comparable is an earlier similar job used as a check on the new price. For every one offered, Claude states what made it comparable and where the new job departs from it, since a comparable stripped of its differences is misleading. The skill illustrates this with the same part ordered at half the quantity, in a different finish, against a material market eighteen months older. It holds that such an order is not the same job and that the estimator needs those facts to judge how much weight it deserves.